**Prove your domain showing a message and no record**

The **Prove your domain** dialog box in the Claude Console normally supplies a DNS TXT record for a Linked billing app's domain. Sometimes it displays a message in place of that record, for example one saying that the organization already has 20 domain names. The developer can't continue until the issue in the message is resolved, and Anthropic support can help with it. Linked billing is part of the Claude Platform OAuth beta.